**Q: How does Clinical Trial Forecast get the record for a single trial, and what happens if the fetch fails?**

In runs with an outside registry route, the Clinical Trial Forecast skill in Anthropic's anthropics/life-sciences repository offers two ways. One is the connector's get-trial-details tool for the NCT id. The other is `web_fetch` of the trial's `record_url` from the batch file, which is the registry's API v2 record limited to the fields that the record shape needs. If `record_url` returns an error, the sub-agent fetches the whole record instead:

```
https://clinicaltrials.gov/api/v2/studies/<NCT>?format=json
```

It then says so in the step's problem field. Runs without an outside registry route use the attached records.